**Q: Just checking: in the initiating-coverage skill, the investment thesis is the first synthesis piece Claude writes, and it's built around a few pillars?**

That's correct. Step 4 of Task 5 (Report Assembly) of the initiating-coverage skill, in the equity-research plugin of Anthropic's anthropics/financial-services repository, covers the synthesis sections and begins with the Investment Thesis, at 800-1,200 words. The thesis has 3-5 key pillars of 200-300 words each. The instructions call for leading with a key statistic, quantifying the financial impact and including a timeline. Step 4 follows Step 3, in which the quantitative sections that interpret the financial model are written.